Whether a session needs input, what its last response said, and when the user last interacted with it can all be read from one row, alongside the session itself. Claude Code displays such a row for each session in agent view, the feature Anthropic introduced in May 2026 for managing all sessions in one place.